An IT support lead, Darnell, gets two tickets about Claude Code in one morning. One engineer saw a waiting message once and it vanished. The other sees it on every single try and has been blaming the model.

Both are describing the `Waiting for API response · will retry in … · check your network` banner, which Claude Code shows when no data has arrived for a request for a while. The first ticket needs no action: the banner clears by itself as soon as data starts flowing again or a retry succeeds. The second ticket is the real one, because a banner that returns on every attempt should be treated as a network issue.

Darnell should also ask whether the engineer connects through a gateway. If the banner there comes and goes while Claude thinks, the fix is to update Claude Code to v2.1.309 or later.